Before writing his own code review helper, Daniel wants to check whether Anthropic already offers something similar for Claude Code. He has been searching forum posts and doesn't trust that the lists he finds are current.

There are two direct ways to see what Anthropic's official plugin marketplace lists. A marketplace is a catalog of plugins, the installable bundles of skills, agents, hooks, and MCP servers.

Inside a Claude Code terminal session, he runs this command and opens the **Discover** tab:

```
/plugin
```

That tab shows the plugins from his marketplaces, and he can install one from it. Claude Code adds the official marketplace at the first interactive terminal session unless a managed policy blocks it.

Away from the terminal, Daniel can browse claude.com/marketplace/plugins, the plugins area of the Claude Marketplace website.